**What's the right way to get Claude for M365 traces into a hosted observability backend? Should I put the backend's API key in the export headers?**

Keep the key out of them, because export headers reach the browser of every signed-in user. Instead, run your own OpenTelemetry Collector and set it as the add-in's custom collector endpoint. Configure the `cors` block on that collector's OTLP HTTP receiver so it accepts cross-origin posts from the taskpane at `https://pivot.claude.ai`, then have it forward the data to your backend. Your collector makes the authenticated call, so no credential has to appear in the export headers. This layout also gets around the fact that managed ingest endpoints such as Grafana Cloud generally don't answer browser CORS preflights.